Filtering Claude API user profiles with `enforcement_status[]=restricted` or `enforcement_status[]=banned` can fail with a `400` because of a beta on the request. The same beta strips `enforcement_status` and `enforcement_actions` from the profiles returned. Other betas you send can stay; only the user profiles one has to go. Look in the `anthropic-beta` header for `user-profiles-2026-09-04` or an older user profiles beta, and remove it.